A genealogy research companion holds conversations that stretch across dozens of ancestors and hundreds of turns. Its developer wrote a C# routine that deletes the oldest messages whenever the history grows large, and would prefer to have the API manage the context.

Compaction, a beta context-management feature of the Claude API, fits this need. In the Anthropic C# SDK it is requested through the beta endpoint with two settings: the beta flag `compact-2026-01-12` in `Betas`, and a `BetaCompact20260112Edit` listed in `ContextManagement`. The request type is the beta namespace's `MessageCreateParams`, which has no `Beta` prefix. The example uses Claude Opus 5.6, with `messages` holding the history:

```csharp
using Anthropic.Models.Beta.Messages;

var betaParams = new MessageCreateParams
{
    Model = "claude-opus-5-6",
    MaxTokens = 16000,
    Betas = ["compact-2026-01-12"],
    ContextManagement = new BetaContextManagementConfig
    {
        Edits = [new BetaCompact20260112Edit()],
    },
    Messages = messages,
};
BetaMessage resp = await client.Beta.Messages.Create(betaParams);
```